**List roles and `organization_role`**

List roles returns custom role-based access control (RBAC) role assignments in the Claude Compliance API. These are independent of `organization_role`, the field on user records that holds a person's built-in membership level within the listed organization. `organization_role` is one of `admin`, `billing`, `claude_code_user`, `developer`, `managed`, `membership_admin`, `owner`, `primary_owner`, or `user`. The two are separate axes.